**The upgrade failed and the evidence has vanished**

A developer who maintains an invoice-matching agent starts an upgrade on Kubernetes, goes to lunch, and returns to a failure. When he looks for the record of the database step, there is nothing left to read.

In self-hosted Claude Managed Agents, the migration is the database schema change that runs before the servers start, and on Kubernetes it runs as a Job. Its log can disappear once the Job stops retrying. During an upgrade or a rollback, the time to read it is while `helm upgrade` is still waiting.

Since his log is gone, he reruns `helm upgrade`, which is fine because the migration is safe to repeat. While Helm waits, he prints the log, with `$server` set to the name of the server's Deployment:

```bash
kubectl -n cma-server logs job/$server-migrate
```